**`DisableThread` and its equivalents**

`BetaToolRunnerParams{DisableThread: true}` is how the Go SDK creates a beta tool runner that doesn't use message threads. Message threads are a beta feature of Claude's Messages API that keeps a conversation on the server so each turn carries only new messages. The beta tool runner uses a thread unless an opt-out like this one is given when the runner is created. Other SDKs spell the opt-out as follows:

```
Python:      tool_runner(..., thread=False)
TypeScript:  toolRunner({ ..., thread: false })
C#:          ToolRunner(parameters, tools, thread: false)
```